**Q: `max` is only a hair above `xhigh`, right? Thinking of using it for a customer-facing feature on Claude Fable 5.2.**

The gap is bigger than that. At `max` effort, Claude Fable 5.2 has slow turns and uses many more tokens than at `xhigh`, which is hard to square with customers waiting for a response.

Anthropic intends `max` for two situations: measuring the model's ceiling, and the rare task where time and tokens don't matter. Its most reasonable use is on open-ended problems such as scientific discovery and mathematics. For your feature, begin at `high`, the default on the Claude API, and move down to `medium` wherever your evals hold.